**The Claude Code Review check run**

**Claude Code Review** is the name of the GitHub check run that confirms Code Review setup worked. To see it, open a test pull request that is ready for review in one of the repositories added to Code Review; the check run appears within a few minutes. If the repository is already set to **Manual (@claude review)**, where reviews run on request, start the first review by commenting on the pull request:

```
@claude review
```